A developer at a property management company uses Claude through Amazon Bedrock to turn tenants' maintenance messages into one-line work orders. She has rewritten her instructions four times, adding a sentence for each result she disliked, and the prompt is now a long list of rules.

She can show Claude what she wants instead of only describing it. Placing sample input/output pairs in a prompt to guide Claude's responses is called "one-shot" or "multi-shot" prompting, and it is one of the most effective prompt engineering techniques. Each pair holds a sample input and the ideal response to it:

```
Here is a example input with an ideal response
<sample_input>
The kitchen tap in 4B won't stop dripping, can someone come by?
</sample_input>
<ideal_output>
Unit 4B: repair dripping kitchen tap
</ideal_output>
```

The pair goes into her prompt alongside the instructions and the tenant message to be processed.